**Re-sending the bus timetable on a slow connection**

A rural transit kiosk answers riders' questions with Claude, and every request carries the full timetable file over a weak link. The operator also wants a weekly ridership spreadsheet that Claude builds with the code execution tool, and the developer is unsure how to get that file out.

The Files API on Claude Platform covers both directions.

For input, the kiosk's backend uploads the timetable once and then refers to it by `file_id` in later requests. Each rider's question carries that identifier in place of the file's contents.

For output, the Files API downloads files that skills or the code execution tool create. Once Claude has produced the ridership spreadsheet through code execution, the backend fetches it with the same API and hands it to the operator.